After installing the AWS CLI (version `2.13.23` or newer) and entering credentials, a developer getting ready to call Claude on Amazon Bedrock has one thing left in the CLI setup: finding out whether those credentials actually work. The check for the `bedrock-runtime` setup is a single AWS CLI command:

```bash
aws sts get-caller-identity
```